**What revoking a connect token does to an MCP tunnel**

In Claude Enterprise, a cluster or host uses a connect token to connect its MCP tunnel to Anthropic. Someone who copies that token could take requests intended for your MCP servers, and revocation is how an Owner ends that access.

Revocation acts in two stages. A revoked connect token can no longer open new connections. Connections that were already open last a little longer: they close within about 5 minutes, or within 1 hour if Anthropic's token check is having an outage.

During that interval, the holder of the leaked token can still take your requests, and those requests can fail. The token by itself doesn't let the holder read them. The standard leaked token response doesn't pause for this interval, so after a successful revoke you continue to the next step without waiting for the open connections to end.

Research preview tunnels can reach this standard response too. For a tunnel whose page says "Use connect tokens for this tunnel" or shows a **Beta token**, suppose the exposed item is something other than the Beta token, a Tunnels API key, a cluster, a host, or an Owner's account. If a compromise case applies, you follow the response for a compromised MCP tunnel. Otherwise, you follow the leaked token response, which begins with the revoke.

The Beta token works differently from a connect token. It has no **Revoke** at all, so an Owner rotates an exposed one and contacts the Anthropic account team.